**Toning down capital-letter commands in older system prompts**

"CRITICAL: You MUST use this tool when..." is the kind of line developers wrote to push a model that used its tools or skills too rarely. On Claude Opus 4.5 and Claude Opus 4.6, replace it with calmer phrasing:

```text
Use this tool when...
```

These two models are more responsive to the system prompt than their predecessors, so emphasis meant to correct too little use might now lead to too much. That excess use of tools or skills is called overtriggering.